**Q: I'm new to this. I'd like a runner machine to start only when someone actually kicks off a Claude Code session in our self-hosted environment. Do I have to write something that watches the queue?**

Claude Code includes the watcher. Self-hosted environments, which are in public beta on Team and Enterprise plans, support on-demand runners through this subcommand:

```bash
claude self-hosted-runner orchestrator
```

The orchestrator polls Anthropic for sessions that are queued with no runner available. For each one it finds, it invokes your `spawn-runner` hook, which boots one runner for that session. The hook is the part you supply, and it determines the image and environment variables that each new runner starts with. The alternative is a fixed fleet, a static set of replicas scaled on Prometheus metrics.